A Claude API answer that stops partway on a request with thinking may have hit its token ceiling, because reasoning and reply text share a single hard cap. That cap is `max_tokens`. It is useful for bounding what one request can spend, provided it leaves room for both parts. It doesn't bound a complete tool loop, since the limit is per request and each call in the loop gets its own.